**Found `risk_detection.serve` set to `false` in our settings file. What's the right way to get risk detection showing again on self-hosted Managed Agents? We deploy with Docker Compose.**

Remove the setting from the settings file, then apply the change.

On Docker Compose, there is a second place to look. Open `.env`, and if it sets `CMA_RISK_DETECTION__SERVE`, delete that line and follow the Docker Compose restart step. Whenever you run `docker compose up`, use a terminal with no `ANTHROPIC_`, `CMA_`, `SSL_CERT_`, or proxy variables set, and the `COMPOSE_FILE` value or `-f` options that started the stack.

Risk detection stays off regardless if your self-hosted Claude Managed Agents server uses your own authorization service, or is set up for several tenants or to reject calls with no workspace.